A machine learning engineer has drafted a notebook whose middle is one long list of options, followed by several unexplained snippets and a paragraph on what a loop does. He senses that it reads like a reference manual. The cookbook-audit style guide in the anthropics/claude-cookbooks repository describes what the body of a cookbook, its Core Cookbook Sections, should be instead: "Each feature/concept gets its own section that teaches through demonstration, not documentation." The guide also names three things to avoid, which are feature dumps, over-explaining the obvious and code without context. His draft has all three. He splits the long list so that every feature or concept has its own core section with a demonstration, removes the explanation of the loop, and gives each snippet surrounding context.